A firewall engineer receives a change ticket for the agency's Claude Desktop rollout. Her usual form has a field for destination IP ranges, and she emails the project team asking which ranges Claude for Government uses.

There are none to give her. Claude for Government does not publish IP addresses for its host or for its sign-in service, so both must be allowlisted by hostname. Connections to each of them use HTTPS on port 443.

Her rules therefore need two hostnames. The first is the Claude for Government host, which is the same domain name that the agency uses to access Claude for Government. The second is the Claude for Government sign-in service, a separate host that the agency's Anthropic representative provides. She allows both names on port 443.